A team that wants Claude to work in several languages through both the Messages API and Managed Agents has three platforms where that pairing is listed as available. They are the Claude API, Claude Platform on AWS, and Claude Models on Google Cloud (Anthropic managed). Whichever of the three the team deploys on, multilingual support extends to all Claude models under either API, so the language requirement does not narrow the model choice.